Missing or weak search terms can be ranked in priority order by comparing against relevant organic competitors (competitors in unpaid search results). Planning such Semrush Keyword Gap comparisons and prioritizing those terms is what the Claude marketplace listing for the Semrush Skills - Automations.app plugin describes for the skill named `semrush-keyword-gap`.